Moving a Claude Enterprise organization from one parent organization to another is done on request and is rare in practice. The move has a cost for role-based permissions: the organization's groups and roles become undefined, and they need to be re-created afterward. This relates to how groups are structured, as they are managed at the parent organization level and propagate from there to child organizations.